**`saved_reports.md` in the report-builder skill**

`saved_reports.md` is the file that the report-builder skill in Anthropic's Small Business plugin tells Claude always to read first. When an owner asks for a saved report by name, Claude is meant to find it there and run it, not ask again about metrics and period:

```
Owner: "Run the Monday report."
Claude: [reads saved_reports.md, finds it, runs it]
        "Monday operating pack — week of Jul 20..."
```

The skill's promise is "describe it once." Its gotchas file says that asking the same five questions every month breaks that promise and the owner stops using it.